**Looking up registered buckets in the Claude API**

Newest first is the order in which the Claude API lists the buckets that an organization has registered from its own cloud account, which the API calls External Storage. That listing comes from `GET /v1/organizations/external_storage`. When only a single entry is wanted, its ID is added to the path, as in `GET /v1/organizations/external_storage/{external_storage_id}`. Among the beta Organization endpoints, the first call is List External Storage and the second is Get External Storage.